**Q: My Zoom App server runs fine on port 3000. I assume I can skip the tunnel and point Zoom straight at my plain HTTP local server?**

That won't work. The Debugging Guide in the Zoom plugin's `zoom-apps-sdk` skill, part of Anthropic's knowledge-work-plugins repository, says Zoom Apps need HTTPS. For that reason it treats ngrok as required for local development. ngrok provides an HTTPS tunnel to your local server. Install it from https://ngrok.com and then start the tunnel:

```bash
ngrok http 3000
```

Copy the resulting URL, which has the form `https://xxxxx.ngrok.io`. That HTTPS address is the one you enter in your app's settings in Zoom Marketplace, for example as the Home URL.